A trivia-question generator limits how many searches each request may run, asks for source references and marks its web tools for caching. All three are options on the Messages API web search and web fetch server tools. The developer now rebuilds the generator on Claude Managed Agents and looks for the matching fields.

They do not exist there. The Managed Agents `web_search` and `web_fetch` tools have no `max_uses`, `citations` or `cache_control` settings, so those fields are dropped from the ported configuration.

Two other differences affect the domain filters, which keep the names `allowed_domains` and `blocked_domains`. Each list holds at most 64 entries, and a `web_fetch` domain cannot carry a path, so `example.com/facts` becomes `example.com`. A list that breaks either rule gets a 400 `invalid_request_error` on agent create or update, and on a session create or update that supplies `tools`.